**On the Claude API I check a response header to see which workspace handled a call. Same trick on Google Cloud when debugging cache diagnostics?**

The check differs by platform. Cache diagnostics can compare two Messages API requests only if they ran in the same organization and workspace; otherwise the result is `previous_message_not_found`. On the Claude API, take both responses and compare their `anthropic-workspace-id` headers. On Claude Models on Google Cloud (Anthropic managed), look at the requests instead: compare the workspace ID that appears in the two request URLs. If the values match and you still get `previous_message_not_found`, the other typical causes are an earlier request sent without the `diagnostics` object or too much time between the calls.